# Worked example: 1,000 charts in a burst or in a trickle

Suppose a Claude Managed Agents agent reads 1,000 charts, and suppose your charts cost what Anthropic measured on the Chartography benchmark. Timing changes the bill. When another session of the same agent ran in the last 5 minutes, a new session's first request reads the shared system prompt and tools from the cache. Anthropic's per-chart prices assume that case. A chart run on its own costs about $0.03 USD extra on Claude Opus 5 or Claude Opus 5.5 and about $0.12 USD extra on Claude Fable 5.1.

| Model at `low` effort | Score | Burst (cached) | Trickle (each chart isolated) |
| --- | --- | --- | --- |
| Claude Opus 5.5 | 68.7 | about $30 | about $60 |
| Claude Fable 5.1 | 62.5 | $150 | about $270 |
| Claude Opus 5 | 49 | $160 | about $190 |

The totals multiply the measured prices ($0.03, $0.15 and $0.16 USD a chart) by 1,000 and omit sandbox time, which added under 1% in the August 2026 runs. Opus 5.5 has the top score and the smallest bill in both columns.

For more accuracy, Fable 5.1 alone reached 67.5 at `medium` (August 24, 2026, two runs per setting, with six August attempts scored 0 at the 15-minute session cap) and averaged 80.0 at its default, `high` (October 7, 2026).

An advisor pairing is the costly route here. Low-effort Opus 5 consulting a Fable 5.1 advisor averaged 65.0 at $0.47 USD a chart on August 30, 2026, or $470 for the burst. That is about 1.8 times the per-task cost of Fable 5.1 alone at `medium`, for a score equal within run-to-run noise. A consult that fires on most tasks costs more than running the stronger model directly.